A helper function in a podcast production assistant stamps a cache marker on everything large. When a lengthy audio-mixing tool is introduced mid-session, the marker ends up on both the wrapper block and the tool entry inside it.

Claude Platform's Messages API allows only one of the two. With the `inline-tools-2026-09-15` beta header, a system message's `tool_addition` block can hold a `tool_definition`, whose `definition` takes the tool's usual configuration, including `cache_control` and `defer_loading`. Three rules apply:

- `cache_control` sits on the `tool_addition` block or inside `definition`, never in both places.
- It uses up one of the request's cache breakpoints, counting toward the limit.
- A definition marked `defer_loading: true` can't carry `cache_control`.

The helper should pick a single location and skip deferred definitions. Defining tools in a message is available on models that support mid-conversation system messages, such as `claude-opus-5-6`.